**Which integrations can receive files from your computer**

Grace, a freelance consultant, wants Claude Code to push deliverables from her laptop to a client's project tool and to Google Drive. She is deciding how to connect each one.

For the project tool, the feature she needs is file transfers to connectors, which is in beta. It works with connectors (MCP servers connected through claude.ai) that are added in claude.ai from the Anthropic Directory at https://claude.ai/directory and that support file transfers. Grace should look for the tool there and add it in claude.ai. Transfers also need an interactive local terminal or VS Code session, Claude Code v2.1.333 or later, feature-flag fetching on, Code Mode off and no custom `ANTHROPIC_BASE_URL`.

Google Drive follows a separate path. Google Drive, Gmail and Microsoft 365 use their own file tools instead, and uploads to them can go without a prompt when her permission mode and rules allow.